Getting latency and output length to show up as columns for a Claude app's eval starts with choosing them when the `/claude-api build-eval` workflow asks which per-case measurements matter for the flow. Those columns then appear in the report (full viewer) and in the status table of hillclimb, while measurements that were passed over stay out of both. The chosen set is what becomes `perf_fields` in `_state.json`.